Membership in the right organization and a certificate are both prerequisites before a connector can work over an MCP tunnel in Claude Enterprise. To confirm the first, see that the tunnel appears under **Tunnels** for the connector's own organization. To confirm the second, open the tunnel's page in claude.ai. A tunnel that lacks its certificate gets no requests from Claude, and the page marks that state with **Needs certificate**.